Amara coordinates events and is drafting a Claude Code plugin command that builds a project, adds its subtasks, connects them and labels them. She wonders which of these should happen first.

The "Multi-Step Workflow" pattern in the plugin-dev toolkit's mcp-integration guide, part of `anthropics/claude-plugins-official`, gives the order inside its Execute step, which is a chain of calls to MCP (Model Context Protocol) tools:

```markdown
3. **Execute**: Chain of MCP tool calls:
   - Create parent resource
   - Create child resources
   - Link resources together
   - Add metadata
```

For Amara, the project is the parent resource and comes first. The subtasks are the child resources and come second. Linking follows once both exist, and metadata is added last. Execute is the third of the pattern's five steps, after Setup and Validate and before Verify and Report.